**Passing a version, betas or a workspace when deleting a vault credential**

A request that deletes a credential from a vault through the Claude API may carry a version string, a list of beta values and a workspace ID string. None of the three is marked as required. On the beta Delete a Credential endpoint, the version travels in `anthropic-version`, the list of `AnthropicBeta` values in `anthropic-beta`, and the workspace ID in `anthropic-workspace-id`.